A support agent gets a complaint: three weeks ago a customer was stopped from entering a video consultation with a financial adviser, and she wants to know why. The cutoffs have changed since then, and nobody can tell which ones applied that day.

The probe-sdk skill in the Zoom plugin for Claude gives advice that prevents this gap. It recommends logging the readiness policy version with each Zoom Probe SDK final report, so that support can reproduce decisions. The readiness policy holds the `allow`, `warn` and `block` thresholds for network, audio and video outcomes, and the skill's example of a version label is `policy_version=2026-02`. With that label stored beside every final report, the agent could look up the customer's report, see which policy version was in force, and apply those thresholds to the recorded results.